Yuki, a lab manager, created a new Slack channel for equipment orders and wants Claude's help there. She was reading a thread when she tried the invite command in the reply box, and Slack refused it.

Claude Tag, which is Claude working in a Slack workspace, only works in channels Claude has been added to, so Yuki had the right idea and the wrong text box. Slack rejects `/invite` when it is sent from inside a thread. She should leave the thread and run the command in the channel's own message box:

```text
/invite @Claude
```

A second route skips the command. If she mentions `@Claude` in a message, Slack prompts her to add it. After either step, she can hand Claude tasks in that channel.